**I've always romanized Hindi and Arabic before passing them to language models. Should I keep doing that for Claude?**

Drop that step. For optimal results, submit text to Claude in its native script rather than in transliteration, which is the practice of rewriting a language in another alphabet, such as spelling Hindi or Arabic words with Latin letters. Claude processes input and generates output in most world languages that use standard Unicode characters, so the original text can go into your request as written. If your pipeline has both a native-script version and a transliterated version of the same content, send the native-script one. It also improves reliability to state the input and output languages explicitly in your prompt.